On the first day of a new project, a postdoc in neuroscience opens Claude with a folder of protocols, drafts and results beside him. His instinct is to start pasting and see what happens. The Claude Academy course AI Fluency for Scientists (beta) advises a different order: lay the groundwork before giving an AI your work. That means developing a plan for how you will collaborate with the AI and deciding what data you feel comfortable sharing with it. The course's opening part, "Lay the groundwork," is built for this moment. A learner who finishes it understands different approaches for collaborating with AI and has rules for what to share. The postdoc would settle those two things first and bring in his files afterward.